Last month a municipal library finished building a scored test suite for its book-recommendation assistant, which runs on the Claude API. The suite produces a number, the number is lower than the librarians want, and the developer has no routine for raising it.

This is the point where hill-climbing on an eval applies. An eval is a repeatable way to measure a Claude-powered app, and hill-climbing picks up where eval-building leaves off: measurement exists, and the goal is now to move a number on that fixed eval. The developer starts the workflow with `/claude-api hillclimb`. It runs the eval, reads the failures, changes something in the codebase and runs again. The number is usually the quality score, though cost or latency can be the target while quality holds. Had the library no way to score the assistant yet, eval-building would come first.